**Q: I have failed checks, reviewer comments and long run logs from my Agent Skill evals, and cross-referencing them by hand is taking forever. Is there a better way?**

Yes. The most effective approach is to hand the material to an LLM and ask it to propose changes. Give it all three signals: the failed assertions (pass/fail statements the outputs didn't meet), the human feedback, and the execution transcripts (full logs of what the model did in each run). Include the Agent Skill's current `SKILL.md` as well. An LLM can synthesize patterns across failures, reviewer complaints and transcript behavior that would be tedious to connect manually. You then review its proposed changes before applying them.